**Q: I assumed Claude could only write slide text and I'd have to rebuild everything in Canva by hand. Is that right?**

No, not if you connect the Canva connector in Claude.ai. The connector links Claude to Canva, and with it connected Claude can generate complete slide decks that you open and edit directly in Canva. From there you adjust the design, emphasize the key points, and add your own visual style. Claude can make formatting errors on slides, so say in your prompt that it should check for mistakes, confirm that no text or elements overlap, and choose font sizes that keep the slides from getting overcrowded.